Most Go modules that live on a well-known public host, for instance `k8s.io`, `golang.org` or `github.com`, get full service in a Claude Managed Agents (beta) cloud environment running `limited` networking. Which module hosts qualify is set by a list that Anthropic keeps, so a developer cannot extend it by editing `allowed_hosts`. The two Go services that follow this list are `proxy.golang.org` and `sum.golang.org`.